**Q: If I keep `anthropic-efs-` out of a role's name but group my roles under an IAM path containing it, is that OK for the EFS bucket?**

No. Leave `anthropic-efs-` out of both the names and the paths of your own roles. With customer-owned storage for Enterprise Frontier Safeguards (EFS, beta) on Amazon S3, the setup file installs a bucket policy that refuses every IAM role whose name starts with `anthropic-efs-`, apart from the roles that belong to that particular setup, and roles of yours that carry the string get refused.

The rule also covers the role that deploys the CloudFormation or Terraform file, so check that role's name and path before you run the deployment.